**Q: I ran Add-AppxPackage on a shared Windows machine and assumed everyone who logs in would have Claude Desktop. Only my account sees it. Why?**

The Claude Desktop MSIX is packaged as a per-user application, and `Add-AppxPackage` registers it for the current user only:

```powershell
Add-AppxPackage -Path "Claude.msix"
```

To cover everyone on the device, provision the package instead:

```powershell
Add-AppxProvisionedPackage -Online -PackagePath "Claude.msix" -SkipLicense -Regions "all"
```

`Add-AppxProvisionedPackage` stages Claude Desktop machine-wide, which makes it available to every user on that Windows device, including standard users who have no admin rights. Use the first command when one person needs the app under their own account, and the second when the whole machine should have it.